An engineer at a real-estate listings platform wants brokerages' Claude requests on Amazon Bedrock to go unstored. The console page shows no button for applying, so she switches to the command line for two AWS accounts. One call succeeds, and the other returns `ResourceNotFoundException`.

The command, which needs AWS CLI 2.42.0 or later, requests access to zero data retention (ZDR) for end customers and is run once per account:

```bash
aws bedrock start-trusted-access-program-account-application \
  --program-identifier anthropic-zdr-platform \
  --region us-east-1
```

A successful response contains an `applicationToken`, which goes into the link sent to the admin who accepts the terms in the Anthropic Verification Portal.

The `ResourceNotFoundException` on the second account means that AWS doesn't offer the program to that account. Her next move is to send that AWS account ID to her Anthropic account team.